**Why does the Rust MCP client example talk to Claude with a plain HTTP library? Seems low-level for a tutorial.**

It is a deliberate choice. The Rust Model Context Protocol (MCP) client tutorial (docs version 2026-07-28) sends requests to the Anthropic Messages API directly through the `reqwest` crate, because a direct call leaves the content blocks of each reply exactly as the API returned them. That fidelity matters whenever a reply includes a signed thinking block, a block of the model's reasoning that carries a `signature`. The tutorial's model, `claude-haiku-5-5`, may think before it answers, and the client feeds each assistant turn back on the following request, where those blocks must be unchanged. The dependency is declared as:

```toml
reqwest = { version = "0.13", features = ["json"] }
```